Organization type normally settles the credential for the beta Usage and Cost Analytics API: Admin API credentials for a Claude Console organization, a `read:analytics` key for a Claude Enterprise organization. Two cloud platforms are exceptions, where usage and cost requests are authenticated with the platform's own credentials instead. They are Claude Models on Google Cloud (Anthropic managed) and Claude Platform on AWS.